# Recipes for a Java billing service: controlling Claude's tool calls

These recipes cover a service that uses the Claude Messages API with three custom tools: `get_order_info`, `send_email` and `create_invoice`. The controlling parameter is `tool_choice`. Java developers write it as `toolChoice`, as PHP developers do, while the C# and Go SDKs use `ToolChoice`. Values below appear in JSON form.

**Recipe 1: some action must happen, and Claude picks it.**

```json
{"type": "any"}
```

Claude has to call one of the three tools, and a reply without a call is not allowed.

**Recipe 2: the email must be sent.**

```json
{"type": "tool", "name": "send_email"}
```

This excludes `get_order_info`, `create_invoice` and a plain reply.

*Check the model before using recipes 1 and 2.* Both types get a 400 error, whatever the thinking settings, on Claude Fable 5.2 and 5.1, Claude Mythos 5.2 and 5.1, Claude Opus 5.6 and 5.5, and Claude Sonnet 5.6 and 5.5. Other models, such as Claude Opus 5, accept them, although they return an error when combined with manual extended thinking (`thinking: {type: "enabled"}`).

**Recipe 3: no tool may run.** Choose `none`, the option that prevents tool calls.

**Recipe 4: a call is optional.** Choose `auto` and let Claude decide.

**Recipe 5: invoice inputs must fit the schema, without forcing.** Keep `auto` and use strict tool use, which means `strict: true` on the tool definition. It governs the inputs of a tool call.

**Recipe 6: the service needs JSON of a set shape.** Keep `auto` and use structured outputs, which govern Claude's response rather than a tool's inputs.